**Rate limit increase permissions: no public route, no workspace scope**

Permission to request higher rate limits on Claude Platform on AWS cannot be granted per workspace. If an IAM statement names a workspace ARN as its resource, the grant does not take effect; the statement has to specify `Resource: "*"`, because the permission lives at the account level. It also corresponds to no public API route. The two actions with these properties are `ListAccountRateLimitIncreaseRequests` and `CreateAccountRateLimitIncreaseRequest`.